The scheduled read loop for Security posture activities pages through the Compliance API Activity Feed and stores each `org_security_control_attestation_updated` activity in a security information and event management (SIEM) system. Its storing step looks like this:

```text
for activity in page.data:
  if activity.id is not in stored_ids:
    store(activity)
    add activity.id to stored_ids
```

Verifying it takes three steps. Have someone attest to a security control, run the loop until the new activity is stored, and then run it once more. On that last run, the activity must not be stored a second time.